**Questions and answers: thinking, tools and streaming in Anthropic Python SDK spans**

The answers below concern the beta OpenTelemetry spans that the Anthropic Python SDK creates for Messages API requests.

*Where can I see the thinking and effort settings I sent?* They are request attributes. The effort setting is recorded as `gen_ai.request.reasoning.level`, and the thinking type as `anthropic.thinking.type`. Like `gen_ai.request.temperature`, `gen_ai.request.top_p`, `gen_ai.request.top_k`, `gen_ai.request.stream` and `anthropic.beta`, they show up only if you set them. They sit beside `gen_ai.request.model` and `gen_ai.request.max_tokens`.

*Does a stream get a different span name?* No, it is still `anthropic.messages.create`. Two attributes are added: `gen_ai.request.stream=true` and `gen_ai.response.time_to_first_chunk`.

*What does time to first chunk measure?* It counts seconds from sending the request until the first `content_block_delta` event, and it serves as the time-to-first-token metric. With extended thinking streaming, that first event is a thinking delta, so the number does not mark the arrival of visible text.

*How does thinking look in recorded content?* With `content_mode` set to `content`, a thinking block is stored as a part of type `reasoning` with a `content` field, and its `signature` is dropped. Ordinary text is a part of type `text`.

*And tools or attachments?* The blocks `tool_use`, `server_tool_use` and `mcp_tool_use` all become `tool_call` parts with `id`, `name` and `arguments`. A `tool_result` or a server tool result becomes a `tool_call_response` with `id` and `response`. For an image, a document or any other block, only the type is kept, for example `{"type": "anthropic_image"}`, and the data never is.

*Should thinking tokens be added to output tokens?* No. Reasoning tokens, reported in `gen_ai.usage.reasoning.output_tokens`, are already counted in `gen_ai.usage.output_tokens`.